**Each of our customers reaches our MCP server at their own address. We set that up when submitting to Claude's Connectors Directory. Can we publish as soon as we get the standard Community approval?**

No, that setup needs the **Verified** label first. In the Connection step of the developer portal at claude.ai/directory/manage, servers whose users connect at different addresses select **Users connect to different URLs** and then pick **Multiple URLs** or **URL pattern**. A listing that uses either option can be published only once it is **Verified**.

Anthropic's automatic policy compliance scan approves submissions as Community connectors by default, so that approval alone won't let you list. If your listing goes to Verified review, a reviewer asks for test access by email; don't enter credentials in the portal.